**Q: How do I run a logging script each time my Claude Agent SDK agent (Python) creates or changes a file?**

Configure a `PostToolUse` hook, which runs its script after a matching tool call completes. The `matcher` names the tool. The Claude Cookbook chief of staff example logs Write and Edit operations on financial reports for audit and compliance, with one entry per tool in `.claude/settings.local.json`:

```json
"hooks": {
  "PostToolUse": [
    {
      "matcher": "Write",
      "hooks": [
        {
          "type": "command",
          "command": "$CLAUDE_PROJECT_DIR/.claude/hooks/report-tracker.py"
        }
      ]
    },
    {
      "matcher": "Edit",
      "hooks": [
        {
          "type": "command",
          "command": "$CLAUDE_PROJECT_DIR/.claude/hooks/report-tracker.py"
        }
      ]
    }
  ]
}
```

Both entries call the same script, which records activity in `audit/report_history.json`. Hooks in that settings file require `setting_sources=["project", "local"]` in `ClaudeAgentOptions`.